Archive Session is an operation of the beta Sessions API on the Claude platform. It is called with `POST` on the session's path followed by `/archive`, where `{session_id}` identifies the session to archive. The operation has its own endpoint, distinct from Delete Session, which uses the `DELETE` method on the session path with no suffix.

```
POST   /v1/sessions/{session_id}/archive   Archive Session
DELETE /v1/sessions/{session_id}           Delete Session
```